# Decision guide: which app should run your Claude plugin?

One Claude plugin can include skills, commands, MCP connectors, and agents, but the apps don't all use everything in it. Chat, Cowork, and Claude Code load what they support and pass over what they don't, which means a plugin may accomplish more in Cowork than in chat. Choose the app by what the task needs.

**Does the task need the plugin's agents?** Agents are specialists that Claude can delegate part of a task to. Use Cowork or Claude Code for them. An ordinary chat conversation skips agents. The exception is a conversation with the unified Claude experience, the one that combines chat and Cowork.

**Does the task need a local connector?** A bundled local connector runs a program on a machine, such as your computer or one in the cloud, instead of reaching a service over the internet. You can recognize one on the plugin's page because it's marked **Runs in each session** or is listed apart from the other connectors. It works in two places: Claude Code, and a Cowork session running on your computer in the desktop app. Chat can't use it.

**Does the task need neither?** Any of the three apps will do, since skills, commands, and non-local connectors work in all of them.

After choosing Cowork, type `/plugin-name:command` to run a command, or describe what you want and let Claude load the skill that matches. Cowork also runs the plugin's agents. After choosing Claude Code, type `/plugin-name:skill-name` to run one of the plugin's skills.